**Finding out which files changed on a staging server**

A configuration file on Lucía's Linux staging server changed while a teammate was working there through Claude Desktop. She searched the file-transfer log and found nothing, and she had assumed that adding `-R` (read-only) to the `Subsystem sftp` line in `sshd_config` would prevent edits.

Neither works for an SSH remote session. Claude Code runs on the host and reads and edits files there directly, and Claude Desktop can list and read files on the host without the SFTP service. The SFTP log therefore doesn't show every file, and options on the `Subsystem sftp` line, such as `-R`, don't limit all of a session's file access.

To record which files a remote session reads or writes, Lucía should audit file access on the host itself, for example with `auditd` on Linux.